# Decision guide: which account does a Sign in with Claude user get?

With Sign in with Claude (beta), your back end ends up holding a validated ID token, a signed set of claims about the user. Three claims decide what happens next: `sub`, `email` and `email_verified`.

**Does an account already hold this `sub`?** Search by `sub` rather than by email address. One person gets the same `sub` at every sign-in to a given OAuth app. A different app receives a different value for that person, and this includes your own test and production apps. On a match, start your own session and you're finished.

**If the `sub` is new, does an account have the same email address?** Asking prevents a duplicate account, and it requires that you requested the `email` scope. The `email_verified` claim has two states only, `true` or absent.

| Account with the address? | `email_verified` | Action |
|---|---|---|
| No | Either state | Present your privacy policy and your own terms, then create an account. |
| Yes | `true` | Use that account, with no login to it required. |
| Yes | Absent | Have the user log in to that account once to prove that it's theirs. |

In the last row, the login is mandatory even when the browser is already logged in to the matching account. Should the user log in to some other account, leave that one unlinked.

**Is an existing browser login enough to link?** No. The fact that the browser is logged in to an account doesn't by itself justify storing the `sub` there.

Once the account is settled, whether new or existing, save the `sub` on it and then start your own session for the user.